Before adding anything to the office's list of approved developer tools, Mei-Ling, an IT administrator at a small logistics firm, fills in a short record for each one. A developer has asked for a way to let Claude consult Microsoft's documentation, and her form has two blank fields: where the service runs and how clients talk to it.

The tool in question is the Microsoft Learn MCP Server, the service behind the Microsoft Learn plugin in the Claude marketplace. An MCP server exposes tools that an AI client can call. This one is a remote MCP server, meaning that clients reach it over the network. The transport, which is the way messages travel between client and server, is streamable HTTP. Mei-Ling therefore enters "remote" in the first field and "streamable HTTP" in the second.